The back end of a recipe-planning service keeps getting `invalid_request` when it starts an approval at `auth.claude.com`. Its developer copied the code from an older integration that sent a client ID, a redirect address and a `state` value, with no challenge of any kind.

Claude Platform OAuth (beta) requires PKCE, defined in RFC 7636, on every authorization request, and the method must be `S256`. A missing PKCE challenge is one of the causes of `invalid_request` from the pushed authorization request (PAR) endpoint, where a back end submits authorization parameters.

To fix it, the developer includes an `S256` challenge in each authorization request and keeps the matching `code_verifier` for the code exchange at `https://auth.claude.com/v1/oauth/token`. Getting the verifier right matters: when a code doesn't match the `code_verifier`, the exchange fails with `invalid_grant`, and the mismatch uses up the code.